When a calendar is connected, the Common Room plugin's weekly-prep-brief skill tells Claude to use the `~~calendar` connector to fetch every meeting scheduled in the next 7 days, or in a range that the user specifies. Claude then keeps only external meetings, meaning those with attendees from outside the user's organization. Internal-only meetings, one-on-ones with colleagues and recurring internal syncs are discarded. For each meeting that remains, Claude notes the company, the date and time, and the names and emails of the external attendees.